A university researcher has pages of her own notes and findings for a conference talk, but no order for them. Each attempt at slides ends up as a pile of topics with no thread. What she lacks is a storyline and an outline. The presentation-story-architecture skill in Presentations & Slides Design - Automations.app, a plugin in the Claude marketplace, is described for that work. According to the plugin's listing, it builds a coherent slide narrative, a story arc and an action-oriented slide outline. The listing also names the inputs: authorized notes, research or a brief. Her own notes and research are the kind of starting material it names. Someone starting with only a rough request could look at the same plugin's presentation-brief skill, which produces a brief. She gets the plugin with the "Add to Claude" button.